**Q: I'm curious about a design choice. Why does the Claude for Manufacturing intake skill insist on listing what its bid recommendation couldn't check, when it could just give the answer?**

The `customer-inquiry-intake` skill gives the reason in one sentence: "A recommendation that does not name what it could not check reads exactly like one that checked everything." A bid/no-bid call made without the plant's capability profile, without ERP closed-work-order cost or without prior quote history would otherwise look the same on the page as one that had all three.

For that reason the skill tells Claude to state each of those gaps. It identifies the silent version as the failure that the plugin's shared file `absent-is-not-zero.md` exists to prevent.